**I'm about to point the MCP Inspector at a server I didn't write. Does the Inspector just trust whatever that server sends back?**

No. MCP Inspector v2 handles a server under test as untrusted input. Content arriving from the server is escaped, sandboxed or bounded. OAuth gets attention too: a server can steer some of the OAuth requests that the Inspector makes, and those requests are kept away from cloud metadata services. These measures cover what the server sends to the Inspector. They don't change how a stdio server is run: if the Inspector starts the server as a local stdio process, it runs as you and can usually read anything the Inspector can read.